**Reading the outcome of a file rewind (TypeScript Agent SDK)**

An app that calls `rewindFiles()` in the TypeScript Agent SDK gets back an object in which it can always count on one boolean, `canRewind`. Everything else may be missing, so code should allow for `undefined`: the `error` text, the `filesChanged` string array, and the numeric `insertions`, `deletions` and `skippedLinks` counts (the last needs Claude Code v2.1.216 or later). The type of this object is `RewindFilesResult`.

```typescript
function report(result: RewindFilesResult) {
  console.log(result.canRewind, result.error);
  console.log(result.filesChanged ?? []);
  console.log(result.insertions, result.deletions, result.skippedLinks);
}
```